# Decision Guide: Which Connector to Use With the Product Management Plugin

Anthropic's product-management plugin for Cowork and Claude Code, found in the knowledge-work-plugins repository, includes MCP connections that link Claude to the tools a product team works in. The cases below match a need to the connection that the plugin's README lists for it.

**If the need is team context or stakeholder threads,** the relevant category is chat. Slack is the included chat connection.

**If the need is roadmap integration, ticket context or status tracking,** look to the project tracker category. Five trackers are included, so a team working in Linear, Asana, monday.com, ClickUp or Atlassian finds its tool among the bundled connections.

**If the need is usage data, metrics or behavioral analysis,** the category is product analytics. The plugin includes two connections here, Amplitude and Pendo.

**If the team's tool is not among those included,** open `CONNECTORS.md`. The README lists this file under its additional options as the place to find alternative tools in each category, so a team that uses a chat tool other than Slack, or an analytics product other than Amplitude or Pendo, would look there.

**If it is unclear what is already connected,** or an unfamiliar placeholder turns up, the answer is again `CONNECTORS.md`. The README's note on this reads: "If you see unfamiliar placeholders or need to check which tools are connected, see CONNECTORS.md."